`checkDependencies()` in Anthropic Sandbox Runtime (srt) returns a warning when the copy of the package is placed where a sandboxed command could rewrite it, such as `<project>/node_modules/` in a project that is writable. The same warning is also logged under `SRT_DEBUG`. The placement matters because the next `srt` run there would execute the rewritten copy unsandboxed.